**`/webinars/{webinarId}`**

`/webinars/{webinarId}` is the Zoom REST API path that addresses one existing webinar by its ID. The webinars reference in the partner-built Zoom plugin (anthropics/knowledge-work-plugins) lists three HTTP methods on it. `GET` retrieves the webinar, `PATCH` updates it and `DELETE` deletes it. The path is identical in all three calls, and only the method differs.

```bash
GET /webinars/{webinarId}
PATCH /webinars/{webinarId}
DELETE /webinars/{webinarId}
```